To save what a shopper or merchant says for later sessions, the saving can be handed to a second agent running in its own thread or process. It reads the conversation after each turn, or every few turns when a session runs long, and then creates, updates, or deletes stored facts while maintaining a working context of its own throughout the session. This asynchronous memory-writing pattern is the one Ali Shazal and Matthew Koen recommend in Anthropic's "A guide to the anatomy of effective commerce agents," dated September 2, 2026.